Every time a new AI model is announced, a lab head reads the published scores and still cannot say whether it would help her group interpret their assay results. She usually tries a few random questions and forms a vague impression.

The Claude Academy course AI Fluency for Scientists (beta) recommends building a personal benchmark, meaning a repeatable way to measure whether AI is getting better at the tasks you care about. Its reasoning is that new models come out often and their public scores say little about your own work. The final section, "Set benchmarks for the progress that matters to you," guides learners to their own five-task benchmark and has them decide in advance what they will do when a model improves. With it, the lab head can tell in minutes whether a new model is better at her work.